`anthropic.messages.create` sends a basic Claude API request in the Anthropic Ruby SDK. The example passes `max_tokens`, `messages`, and `model`, with the model given as a constant; the symbol `:"claude-opus-5-6"` is also accepted. The returned message's `content` holds blocks, and a text block is identified by comparing `block.type` with the symbol `:text`.

```ruby
anthropic = Anthropic::Client.new
message = anthropic.messages.create(
  max_tokens: 1024,
  messages: [{role: "user", content: "Hello, Claude"}],
  model: Anthropic::Model::CLAUDE_OPUS_5_6
)

message.content.each do |block|
  puts block.text if block.type == :text
end
```